Tired after a noisy night, a database engineer named Oksana wants two adjustments: a standing job should run on a different day, and the pager should fire at a higher number. She wonders whether she can just tell Claude both things in Slack.

Anthropic's On-Call Kit (anthropics/oncall-kit) offers a rule of thumb. If something decides when or where work runs, it is a routine, a scheduled instruction that lives in the Slack channel. If it decides how, and you would want review before it changes, it is a file.

Moving the job's day is a routine change, so Oksana can say it in the channel. The pager number is different. Paging thresholds are policy, so they live in git, in `ONCALL.md`, where only humans change them and do so through a pull request.